After sending a task to his warehouse inventory agent, a developer wants to read what was said in the Managed Agents session without digging through full event objects.

The `ant` CLI, the shell client for the Claude API, lists a session's events and extracts their text:

```sh
ant beta:sessions:events list --session-id "$SID" --transform 'content.0.text' -r --format json
```

Here `$SID` holds the session ID. `--transform` takes a GJSON path, and `content.0.text` picks the `text` of the first item in an event's `content`. List endpoints in `ant` paginate automatically, so he writes no paging loop.

Watching the agent live calls for a different order of steps. `ant beta:sessions:events stream` delivers only the events emitted after the stream opens, so he must open it before sending the message with `ant beta:sessions:events send`. A stream opened afterwards can miss the early events.